**Which values leave the cacheable system-prompt block**

Two kinds of content that vary, the memory directory path (per user) and the environment values (per machine), can be shifted into the first user message of a Claude Agent SDK for TypeScript session. Auto-memory instructions that are static are not shifted and remain in the block of the system prompt that can be cached. Release 0.2.119 set this division for `excludeDynamicSections`.